**Which web interface manages Claude Platform on AWS resources?**

Files, Agent Skills, and batch jobs on Claude Platform on AWS each have a management page, as do the Claude Managed Agents resources (agents, sessions, environments, credential vaults, memory stores, webhooks). The same site covers workspaces, rate limits, cost breakdowns, and usage analytics. Reached by signing in from the AWS Console, it is scoped to your Claude Platform on AWS organization and marks its sidebar, bottom-left, with **Account managed by AWS**. That site is the standard Claude Console, located at `platform.claude.com`.